**Adding a note to a permission prompt with a screen reader**

*Question:* I'm new to Claude Code and use it in screen reader mode. When it asks for permission to do something, I can pick an option, but I'd sometimes like to add a few words of my own. Is there a place for that?

*Answer:* There is. Claude Code 2.1.348, which came out on December 15, 2026, added a note field to permission prompts in screen reader mode. The order of keys matters: first select one of the options in the prompt, then press Tab to reach the note field. If pressing Tab after a selection brings up no note field, run `claude --version` to check that you have 2.1.348 or later.